`agent_toolset_20260401` is the `type` of the agent toolset entry in the `tools` list of a Claude Managed Agents agent. Its `default_config` can enable the tools by default with an `auto` permission policy, while its `configs` list holds settings for individual tools by name. This Python SDK entry for `client.beta.agents.create` leaves the toolset on and disables both web tools:

```python
{
    "type": "agent_toolset_20260401",
    "default_config": {"enabled": True, "permission_policy": {"type": "auto"}},
    "configs": [
        {"name": "web_fetch", "enabled": False},
        {"name": "web_search", "enabled": False},
    ],
}
```